**Q: Where do I send Claude Tag a bug? Is there a separate dashboard where I submit it and collect the results?**

You work in Slack. A Claude Tag bug-fix prompt is an ordinary Slack message, pasted into the channel or thread where the bug is already being discussed. Claude then does the work in an isolated workspace, reports its progress in that thread as it goes, and delivers the outcome to the same thread. What comes back depends on what you asked for. It might be a draft pull request, a writeup of the root cause, or a standing watch that triages new bug reports as they come in. Make sure the channel has a code connection such as GitHub, because bug fixing requires one.